A wrong tool name passes validation and a wrong server name does not. In a Claude Messages API request that uses the beta MCP connector, a toolset may carry per-tool settings for a tool that the Model Context Protocol (MCP) server lacks, an allowance that exists since servers can change their tools. The same toolset is invalid if it refers to a server missing from the `mcp_servers` array. The tolerant field of the `mcp_toolset` is `configs`, and the strict one is `mcp_server_name`.